Farid leads a Working Group whose Model Context Protocol (MCP) prototype has settled down. He wants the project to signal that outside teams may try it in earnest, and he asks what paperwork that takes.

The step is entry into Beta, the stage for real usage under SEP-3392 (Extension Lifecycle, created 2026-09-25). An Extension Maintainer or the Working Group submits an Extensions Track SEP under SEP-2133 and the SEP guidelines, and it is reviewed like a Standards Track SEP. SEP-2133 already requires the proposal to identify the Working Group and the Extension Maintainers (the people listed in the repository's `MAINTAINERS.md`) and to have a reference implementation in an official SDK. Farid's group therefore needs that implementation along with the written proposal. Once the SEP is accepted, the extension moves to `specification/beta/<name>` in an `ext-<area>` repository.